**Q: I'm new to this and trying to work out what covers the everyday running of a store. What does the Shopify plugin give Claude for things like orders, buyers, stock, promo codes and reports?**

Seven tools in the Shopify plugin for Claude cover those areas. For orders there are `list-orders` and `get-order`. Customers are covered by `list-customers`. Inventory has a pair, `get-inventory-levels` and `set-inventory`. Discounts are handled by `create-discount`, and analytics by `run-analytics-query`. These line up with what the plugin's Claude marketplace listing says an owner can do after connecting an existing Shopify store: manage inventory across locations, create discount codes, review orders and customer details, and pull analytics on the store's performance.